Debugging a 400 response from a desktop-automation request? Compare the model with the tool version in `tools`. Certain models, for instance Claude Opus 5.5 when called on the Claude API, refuse earlier computer use tool versions because they accept the toolset only. If the code still declares `computer_20250124` or `computer_20251124`, a migration path exists from both of them. Its destination is `computer_toolset_20260801`, the toolset version of the computer use tool.